A new data analyst at a climate company assumes that proving a ton of carbon was removed takes a few measurements. She asks how much record-keeping a real operation needs.

Charm Industrial's figures show the scale. According to Anthropic's case study, for every ton of carbon it removes, Charm processes tens of thousands of data points spread over dozens of different systems and hundreds of components. Kevin Niparko, Head of Product at Charm Industrial, described the range: "We collect everything from meter readings on our pyrolyzers to truck scale tickets, all of which must be meticulously tracked and verified for carbon credit certification." Pyrolyzers are the machines that turn biomass into bio-oil. The records matter because a carbon credit, a certificate for one ton of CO₂ permanently removed, depends on that data being verified.